Lucia writes a small Claude Code plugin for her documentation team and needs it to pull in a helper plugin. She doesn't care which release of the helper people have, and she would like the shortest possible way to say so.

An entry in the `dependencies` array of `.claude-plugin/plugin.json` can be just a string. The plugin name alone, such as `"audit-logger"`, is one form. The other is `"name@marketplace"`, which resolves the plugin in another marketplace; Claude Code installs such a dependency only if an allowlist permits that marketplace, unless the user already has it installed and enabled at the same scope.

```json
"dependencies": ["audit-logger"]
```

With a bare string, Lucia's plugin accepts any version of the dependency, so a future release that renames an MCP tool she calls would break her plugin for everyone who updates.